**Q: Hi! I'm pretty new to Claude and just heard I can get my own page with a username for showing off artifacts. I've been clicking around and can't find where to begin. Where do I go?**

Start at the bottom left of claude.ai, where your name or initials appear. Select them, then select **Create Claude profile**. Those two steps begin the setup of a Claude profile, which lets you pick a unique @name and share your artifacts at a link like `claude.ai/u/your-username`. Check your plan too: Claude profiles and usernames are in beta on Max and Ultra plans, with Max included as of December 15, 2026.